Three department heads bring repetitive work to the person who manages Claude Enterprise at their company. The general counsel's team checks each incoming vendor agreement against the same internal rules. A communications lead keeps rewriting summaries so they sound like the company. An engineering manager wants outage write-ups that follow the house format.

All three are typical uses for a Claude skill, which is a folder of instructions, scripts, and resources that Claude loads when a task needs it. Legal can have a first-pass contract reviewer that runs against its own playbook. Communications can have a summary formatter that writes in the organization's voice. Engineering can have an incident postmortem in the organization's template. In each case the skill packages the workflow so that Claude handles it the same way every time, already knowing the conventions.